The `"refusal"` stop reason signals that safety classifiers declined a request to Claude Haiku 5.5, a possibility that is new relative to Claude Haiku 4.5. Clients must check for it themselves:

```
stop_reason: "refusal"
```

Server-side fallback isn't available for Claude Haiku 5.5, so the handling belongs in the application's own code. A related step concerns prompts: remove any instruction that asks the model to write its reasoning.